**Q: If one of my subagents delegates to its own helpers, the top-level supervisor has to keep track of those helpers too, doesn't it?**

It doesn't. According to Anthropic's "Building Effective AI Agents" guide, subagents in a hierarchical multi-agent system can have subagents of their own, and those groups are abstracted away from the supervisor. The supervisor, which is the central agent that routes requests and combines results, interacts only with the subagent that leads the team. It remains unaware of any further delegation below that point. From the supervisor's side, a specialist that runs its own team still appears as the one agent it talks to.